# A Claude Code cloud session finds no sandbox on a Linux computer

When a command sandbox is required but missing on a Linux computer involved in a Claude Code cloud session, the repair happens on that computer. Put the sandbox prerequisites in place on it first, and afterwards restart Claude Code on the same machine. The cloud session tells you which computer it means in a message containing `its settings require a command sandbox, and none is available there`.